A developer who wants Claude's answers tied to verifiable passages first decides what form the material takes and how to deliver it. The material may be placed in the request itself (text, base64, or URL) or uploaded ahead of time with the Files API so that the request points to a `file_id`. As for form, there are exactly three choices: custom content, PDF, and plain text. These are the document types supported by citations in the Claude API.